An enterprise architect at an energy company is updating the diagram of company systems. Teams have started adding Model Context Protocol (MCP) servers, and he cannot decide where they sit relative to the integration layer, the data warehouse and the system that coordinates the company's agents.

The MCP Enterprise Interest Group has this question in scope under the heading MCP in Enterprise Architecture. The topic is the definition of how MCP fits into broader enterprise architecture, including integration with existing middleware, data platforms, and agent orchestration layers. Those three map directly onto the boxes in his diagram.

The group examines the topic in search of requirements that MCP does not yet address at the protocol level, and its discussions stay vendor-neutral. He should describe his integration problems as patterns rather than as questions about particular products.